When Claude Code's Edit, Write or NotebookEdit tool gets a permission decision, that decision may be an approval, and the approval can come from a permission mode, rule or hook as well as from a person. The share of those decisions that were approvals, expressed as a percentage, appears in the Team and Enterprise Claude Code analytics dashboard under the name "Suggestion accept rate".